**Repository naming conventions of the Zoom plugin**

The naming conventions of the partner-built Zoom plugin in anthropics/knowledge-work-plugins keep canonical skill folder names aligned with `skills/start/SKILL.md`. The plugin's contribution guide says that the current canonical folders include:

- `general`, `rest-api`, `webhooks`, `websockets`, `meeting-sdk`, `video-sdk`, `zoom-apps-sdk`
- `rtms`, `team-chat`, `ui-toolkit`, `cobrowse-sdk`, `oauth`, `zoom-mcp`
- `contact-center`, `virtual-agent`, `phone`, `rivet-sdk`, `probe-sdk`

That list contains eighteen names.